A paralegal must confirm who has to sign an intercompany arrangement approval, and she recalls that one director has an interest in the deal. The `/written-consent` skill in the corporate-legal plugin of Anthropic's claude-for-legal repository produces a signatory checklist for this purpose.

Required signatories are pulled from the board composition in `~/.claude/plugins/config/claude-for-legal/corporate-legal/CLAUDE.md`. The checklist also records conflict disclosures and the state-law notice rule, which is either confirmed or marked to confirm. Its main lines are:

```
SIGNATORY CHECKLIST — [Action] — [Date]

Required signatories (unanimous consent required):
□ [Director Name 1]
□ [Director Name 2]
□ [Director Name 3]

Conflict disclosures:
[None / [Director Name] has a disclosed interest — confirm whether recusal or disclosure is appropriate]

State law notice: [confirmed-rule-for-state-of-incorporation / confirm]
```

The checklist only prompts the question of recusal or disclosure. The skill flags conflicts, and the attorney handles them.